An integration test for a recipe site's bulk ingredient tagger asserts that the session is idle immediately after the batch finishes. The assertion fails, although the batch completed.

The batch is a dynamic workflow run in Claude Managed Agents (beta): the agent hands many-piece work to a set of threads inside one session. When the run ends, the agent gets an ending notice and takes a turn on it, and the session usually stays `running` through that turn. The test should treat `workflow_run.status_ended` and the later `session.status_idle` as separate moments.

It should also read the idle's `stop_reason`, because a `requires_action` or `retries_exhausted` idle can come first. An interrupt or the session's budget can hold the notice. After an interrupt the agent's turn might not come, so send a `user.message` or read the run's `result` yourself.